One function builds retry headers for a chess-commentary service on every platform it uses, copying the refused request's betas unchanged. That copy includes a fast-mode header the Google-managed deployment shouldn't send.

Fallback credit (beta) discounts the caching cost of retrying a refusal on another model and normally requires identical betas on both requests. Two exemptions depend on the platform, so the function needs branches:

* `fast-mode-2026-02-01` is exempt on the Claude API. A retry on Claude Models on Google Cloud (Google managed) must leave it out.
* `thinking-binding-controls-2026-08-01` is exempt, except on Claude Models on Google Cloud (Google managed) and Amazon Bedrock, where it has to match.

The service can also drop `context-1m-2025-08-07` from the original request and the retry alike when its models have a 1M-token context window, because that beta has no effect on them.